Imagine a Go client created with a `vertex.With...` option whose requests to Claude Fable 5.2 (`claude-fable-5-2`) still stop on refusal, although a client-side fallback was added and nothing reported a problem. Look at the argument order of `anthropic.NewClient`. On clients that use a `bedrock.With...` or `vertex.With...` option, the fallback is silently inert if it was registered behind that option or on one individual call. The fix in the Claude Go SDK is to move `option.WithMiddleware(betafallback.BetaRefusalFallbackMiddleware(...))`, whose middleware lives in `lib/betafallback`, ahead of the platform option when constructing the client.